**Moving my calculator MCP server into the app process**

*My Claude Agent SDK for Python project launches a stdio calculator server as a subprocess. I'd like to drop the subprocess. How much has to change?*

Three small steps cover it. Import your tool functions, which are custom tools defined with the `@tool` decorator. Wrap them in an in-process SDK MCP server using `create_sdk_mcp_server`. Then, in `mcp_servers`, put the server object where the stdio dict (`"type"`, `"command"`, `"args"`) used to be. The `"calculator"` key can stay as it was.

```python
from claude_agent_sdk import create_sdk_mcp_server, ClaudeAgentOptions
from my_tools import add, subtract  # your tool functions

calculator = create_sdk_mcp_server(
    name="calculator",
    tools=[add, subtract]
)

options = ClaudeAgentOptions(
    mcp_servers={"calculator": calculator}
)
```